Two account-related conditions can block voice dictation in Claude Code, and each has its own fix. If no usable claude.ai sign-in was found as you ran `/voice` or began a recording, run `/login` to sign in again; the message for this case is `Voice mode needs a Claude.ai account`. If an administrator's policy has switched dictation off, the organization administrator is the person who can say whether the feature is available, and Claude Code reports it as `Voice mode is disabled by your organization's policy`.